The README of csharp-lsp, Anthropic's C# language server plugin for Claude Code, recommends installing the csharp-ls language server as a global .NET tool. The command it gives is:

```bash
dotnet tool install --global csharp-ls
```

This route is labeled "recommended" in the README and comes first, ahead of the Homebrew alternative for macOS. The README also lists .NET SDK 6.0 or later as a requirement.